A team moving script-driven tool calls off the Claude API to Claude Models on Google Cloud (Anthropic managed) or Microsoft Foundry (hosted on Anthropic) will find every listed model at the destination except one. The feature involved is programmatic tool calling, where Claude's code invokes your tools from a code execution container. The missing model is Claude Mythos Preview. Choosing Claude Platform on AWS would not help, since that platform doesn't list Mythos Preview for the feature either.